# Decision guide: how to install a Claude Code plugin from where you are

The way to install a Claude Code plugin depends on the surface you're using. `/plugin` opens an interactive panel and is typed inside a running Claude Code session. It isn't a program, so a shell prompt can't run it. In the commands below, `<marketplace>` names the catalog the plugin comes from.

| Where you are | What to do |
| :- | :- |
| In a terminal session started with `claude` | Type `/plugin` for the panel, or `/plugin install <plugin>@<marketplace>` |
| At a shell prompt, with no session wanted | Run `claude plugin install <plugin>@<marketplace>` |
| In the VS Code extension | Follow the plugin install steps for the VS Code extension |
| In non-interactive mode (`claude -p`) or the Agent SDK | Don't type `/plugin` there, and install from a terminal you have access to |

**If you already typed `/plugin` in the wrong environment.** The message `/plugin isn't available in this environment` tells you the command can't run where you entered it, as happens with `claude -p` and the Agent SDK. VS Code extension users should turn to the extension's install steps. Terminal users can choose between starting `claude` and typing `/plugin` there, or running the shell install command.

**If you want project scope from the shell.** Pass `--scope project`:

```shell
claude plugin install <plugin>@<marketplace> --scope project
```

The shorter `claude plugin install <plugin> --project` isn't valid. The install command has no such flag, and it stops with `error: unknown option '--project'`.